Ray, a plumber with three vans, has no idea what the exact code for his company's blue is, and the logo file is on a computer he no longer owns. He assumes that rules out branded reports. It doesn't. The brand-style skill in Anthropic's Small Business plugin, which sets how the plugin's pages and documents look, tells Claude never to ask the owner for hex codes, color pickers or file uploads. Its reasoning is stated directly: "Branding costs one pasted link or one spoken sentence, nothing more." Ray can paste his website address or say something like "bright blue and white." If he doesn't care about the look at all, he can say "Skip," which is always an accepted answer and means the clean house default.